A developer at a logistics company is wiring an autonomous shipment-tracking assistant into an internal dashboard. She writes her own HTTP layer, and her review checklist asks two things before she commits: how mature is the feature, and is there a version marker she should record in her configuration?

Claude Managed Agents, the Claude Platform feature for running autonomous agents in sessions, is in beta. Its beta header is:

```text
managed-agents-2026-04-01
```

She should record that exact string, date included, as the beta header for Managed Agents and mark the dependency as beta in her review. The beta status also shows in the Anthropic Python SDK, where an agent is created through the `beta` namespace with `client.beta.agents.create(...)`.